**Q: If a sentence in an asset-comps analysis pulls an approval date from one document and a trial result from another, I assume a single link at the end of the sentence covers it. Right?**

No. The asset-comps writing style guide in anthropics/life-sciences has a "one claim per link" rule. Each number, date or status carries the link of the document that states it, and the linked words say no more than that document does. When one sentence combines facts from several sources, each fact is linked separately, so your sentence needs two links. The writer's own inferences or calculations are marked as the writer's own, with phrases such as "this implies…" or "by our arithmetic…", and they are placed outside the link and not straight after it.